**Q: I've run lifecycle campaigns for years. Does the email-sequence skill plan the whole arc, or does it start writing email one straight away?**

Planning comes first. The email-sequence skill in the Marketing plugin of Anthropic's knowledge-work-plugins repository has Claude define the sequence strategy before drafting any email. The strategy has four parts:

- **Narrative arc:** the story told across all emails, including the emotional and logical progression from first to last.
- **Journey mapping:** each email is assigned to a stage of the buyer or user journey (awareness, consideration, decision, activation, expansion).
- **Escalation logic:** how each email's intensity, urgency or value builds on the previous one.
- **Success definition:** the specific action that signals the sequence has done its job and the recipient should exit.